**Inheritance of rate limits in Claude Platform workspaces**

An organization on Claude Platform has rate limits arranged in groups, such as a group of Claude model versions or the Message Batches API. Each group has limiters, for example `requests_per_minute`. A workspace inside the organization may store its own value for a limiter, called an override. Wherever it stores none, it inherits the organization's value.

The Rate Limits API, part of the Admin API, mirrors this arrangement. Asked with no options, `/v1/organizations/workspaces/{workspace_id}/rate_limits` reports only what the workspace overrides. That is a list of differences from the organization, and it falls short of everything that applies to the workspace. Adding `include_inherited=true` brings in the inherited values as well.

Inheritance shows up in the default response at two levels. At the group level, a group with no override at all is simply left out of `data`. The workspace is still bound by the organization's limits for that group; omission never means unlimited. At the limiter level, a group that is listed may hold only part of its limiters, because overrides are stored one limiter type at a time. In Anthropic's sample, the "Claude Opus 5.5" entry overrides `requests_per_minute` and `input_tokens_per_minute` and omits `output_tokens_per_minute`, which therefore follows the organization.

An override carries its own context:

```json
{
  "type": "input_tokens_per_minute",
  "value": 500000,
  "org_limit": 10000000,
  "source": { "type": "workspace" }
}
```

The organization endpoint would describe the same limiter with `type` and `value` only. The workspace form adds `source`, marking the value as stored on the workspace, and `org_limit`, the organization's figure for that limiter. When the organization has configured nothing for the limiter type, `org_limit` is `null`.